Two developers of a tabletop-campaign generator keep messaging each other "which run do you mean?" They want the C# worker to print something clickable whenever an agent starts on a new adventure.

Each Managed Agents session (beta) has a trace link on platform.claude.com, built from a workspace and the session's ID. Printing it right after `client.Beta.Sessions.Create` returns `session` takes one line:

```csharp
Console.WriteLine($"Trace: https://platform.claude.com/workspaces/default/agents/sessions/{session.ID}");
```

The word `default` in the path is correct only when the API key belongs to the Default workspace. A key from any other workspace needs that workspace's ID in place of `default`. If the pair's staging key lives in a separate workspace, the worker should read the workspace ID from its own configuration and insert it into the URL.